# A Letter to the Newest Member of the Agent Team

Welcome aboard. Our research assistant runs on Claude Fable 5.2 through the Claude API, and that model has preserved thinking. Each `thinking` block carries a `signature` recording the top-level `system` prompt, the `tools` and every message that came before it. If we resend the transcript with any of that altered, the reasoning after the edit is dropped or the request fails. Four habits keep us clear of this.

First, the template engine runs once per conversation. We save the rendered system prompt as bytes next to the transcript, and each later request sends those saved bytes. A server restart, a deploy, an edited template or a newer client does not change what an existing conversation sends.

Second, nothing that varies by session or by request goes into `system` or the opening message. That covers the date and time, the user or account line, the working directory, the environment, feature flags, the model and client version, and instruction files that only we control.

Third, those facts are stated a single time, in the first user turn or in a `role: "system"` message appended after it. When one of them changes, we append a message that names the change and leave the original alone:

```json
{"role": "system", "content": "Primary working directory: /repo/worktrees/x (was /repo)"}
```

Fourth, ask about trust before appending a file. If our user expects Claude to follow the file, it can travel in a user message. If they wouldn't expect Claude to trust it, the text goes only in a `tool_result`. Our stored memory notes fall in that second group, and so does any file that other people can edit.